**Q: I'm new to MCP. I have a server running with a few tools, but how does my app actually talk to it?**

Your application needs an MCP client. In the Model Context Protocol (MCP), the client is the component that lets an application communicate with an MCP server and use the functionality that the server offers. It works as a bridge: your application logic sits on one side, the MCP server sits on the other, and the client connects them. The practical benefit is that your application code does not have to deal with the underlying connection details. It makes simple method calls on the client, such as asking for the available tools or running one of them, and the client carries those requests to the server.